Users of a bedtime-story app complain that nothing happens for a long stretch and then the whole tale lands at once. The developer has been faking a typewriter effect over the finished text, which only adds delay. The app runs on Claude Managed Agents, where that wait is the default: assistant text arrives on the session event stream as buffered `agent.message` events, and each one is emitted only after the model request behind it has finished.

Live previews replace the fake animation. They let the client render text piece by piece while the model is still writing. The app opts in on its stream connection with the `event_deltas[]` query parameter:

```
GET /v1/sessions/{id}/events/stream?event_deltas[]=agent.message
```

Fragments then arrive as `event_delta` events. Previews are best effort, so the app still shows the buffered `agent.message` as the final story once it arrives.